**`InputExamples` alongside `InputSchema` (Go)**

`InputExamples` gives Claude sample inputs for a custom tool. It is set on the same `anthropic.ToolParam` as `InputSchema` and needs no beta header on the Claude API. In this `lookup_order` definition, the `anthropic.ToolInputSchemaParam` requires a string called `order_id`, and the single example supplies `"A-1001"` for that key.

```go
{OfTool: &anthropic.ToolParam{
    Name:        "lookup_order",
    Description: anthropic.String("Look up an order by id. Returns it as JSON."),
    InputSchema: anthropic.ToolInputSchemaParam{
        Properties: map[string]any{"order_id": map[string]any{"type": "string"}},
        Required:   []string{"order_id"},
    },
    InputExamples: []map[string]any{{"order_id": "A-1001"}},
}},
```